Nothing gets cached when you only ask the Claude API how large a prompt is. Caching of prompt prefixes happens solely during actual message creation, so measuring a request involves no caching logic, even if the request contains `cache_control` blocks, which it may. The number you receive is a plain estimate of input tokens. This is how token counting (`messages/count_tokens`) relates to prompt caching.